**Troubleshooting: Claude's suggestions for your research feel generic**

*Symptom.* You asked Claude how it would improve a list of experiments, and the advice is acceptable but could apply to almost anyone. The Claude Academy course AI Fluency for Scientists (beta) describes several causes and a remedy for each.

*Cause 1: missing context.* According to the course, AIs tend toward generic answers unless they know about your work. Supply your research, methods and goals. Before you hand over any of your work, settle on a plan for the collaboration and decide what data you are comfortable sharing.

*Cause 2: a vague request.* An open question such as "tell me how you would improve these experiments" probably returns the improvements that are statistically most likely. The course warns that the most likely improvement is not thereby the best one. The fix is to be specific, since the next draft gets better as your feedback gets more precise. Pick out the weakest experiment, state what is wrong with it, and ask Claude to recommend improvements to all of the experiments on that basis.

*Cause 3: the feedback stops at the edge of your own expertise.* You can have Claude assess its work through the eyes of an expert in a field that you do not know. The course's example prompt begins:

```
If you were a world-class expert in behavior change, focused on helping scientists change how they work by using AI, what recommendations would you give me that would help make these experiments more effective?
```

The recommendations that come back are candidates, and choosing which ones to keep is your decision.